Before a product launch, a kitchen-appliance maker finalizes the troubleshooting notes its support agent draws on and wants a QA role to leave them untouched. The notes sit in a memory store on Claude Platform on AWS. Shutting every write route under `/v1/memory_stores` means denying four AWS IAM actions:

```text
aws-external-anthropic:CreateMemoryStore
aws-external-anthropic:UpdateMemoryStore
aws-external-anthropic:ArchiveMemoryStore
aws-external-anthropic:DeleteMemoryStore
```

That handles direct API calls, but the QA role also starts agent sessions for testing, using `CreateSession` (`POST /v1/sessions`). A principal holding `CreateSession` can still attach a memory store to a session with `read_write` access, and `read_write` is the default. The agent in that session can then write to the store. The four denies alone do not freeze the notes while the QA role keeps `CreateSession`, so the team has to account for that path separately.